To have Claude answer from a search hit and cite it, a C# application adds the hit to the message's `List<ContentBlockParam>` with citations enabled. Any resulting citation has the type `CitationsSearchResultLocation`. The Anthropic C# SDK class for the hit, holding its address, title and text, is `SearchResultBlockParam`, and its own `Content` accepts the bracket syntax shown here.

```csharp
new UserMessageParam
{
    Content = new List<ContentBlockParam>
    {
        new SearchResultBlockParam
        {
            Source = "https://docs.example.com/api",
            Title = "API Reference",
            Content = [new() { Text = "Rate limit: 1000 requests per hour." }],
            Citations = new() { Enabled = true },
        },
        new TextBlockParam { Text = "What is the rate limit?" },
    },
}
```